`deal-sourcing` is a skill in the Private Equity plugin for Claude that runs a private equity (PE) deal sourcing workflow. It discovers target companies, checks the CRM (customer relationship management system) for existing relationships, and drafts personalized outreach emails to founders. The plugin's listing says to use it when sourcing new deals.